Someone writing a coding helper for a university lab tries to begin a run straight away from Go, planning to name the model and instructions as the run starts. He finds that the call expects a reference to something he has not made yet.

In Claude Managed Agents, a session (one run) needs an agent that already exists. `Model`, `System` and `Tools` are set on the agent object, so provisioning with the Anthropic Go SDK starts with `client.Beta.Agents.New`:

```go
agent, err := client.Beta.Agents.New(ctx, anthropic.BetaAgentNewParams{
    Name: "Coding Assistant",
    Model: anthropic.BetaManagedAgentsModelConfigParams{
        ID: "claude-opus-5-6",
    },
    System: anthropic.String("You are a helpful coding assistant."),
})
if err != nil {
    panic(err)
}
```

A tool list goes in the `Tools` field of the same struct. With the agent created, `client.Beta.Sessions.New` can refer to `agent.ID`. Agents persist, so he runs this step once during setup and stores the ID.